`workflows.inline_agents` controls whether a Claude Managed Agents (beta) dynamic workflow, a program that runs many agents in phases, may define agents of its own. It is part of the `multiagent_20261001` block, and its default is `{"type": "enabled"}`. A value of `{"type": "disabled"}` removes that ability. In that case `workflows.predefined_agents`, the list of existing agents available to a run, must contain at least one agent, and a request without one is rejected with a 400.